**A placeholder that closed the door**

For months, a genealogy app has answered its slow archive-search tool with the string "Search in progress, results to follow." Now Declan wants to send the found records afterward under the same `tool_use_id`.

The placeholder blocks that plan. On the Claude API, a call's first `tool_result` with no `status` is a final result, regardless of what its `content` claims. The call has ended, and it accepts no late results, meaning results sent in a later `user` message for an earlier call.

Async tools keep the call open when the first result is a running result:

```json
{
  "type": "tool_result",
  "tool_use_id": "toolu_01",
  "content": "Started search 3. The archive search is still running.",
  "status": "running"
}
```

Declan also needs a model that supports async tools, a custom tool that the request defines, and the wait tool entry `{"type": "wait_20261101", "name": "wait"}` in `tools`. The records then go out as a late result.